**Q: I created a memory store. What exactly do I pass so a Claude Managed Agents session can use it, and can I make it read-only?**

Add an entry to the `resources` list when you call `client.beta.sessions.create` in the Anthropic Python SDK. With `store` as the memory store you created, the entry looks like this:

```python
{
    "type": "memory_store",
    "memory_store_id": store.id,
    "access": "read_write",
    "instructions": "This customer's personal preferences.",
}
```

The `access` field can be `"read_write"` or `"read_only"`, so switch it to `"read_only"` for content that the session should only consult, such as shared product guidance. Once attached, the store appears in the agent's environment as a directory at `/mnt/memory/{store-name}`. Memory stores are a public beta feature of Claude Managed Agents and may change before general availability.